A family cookbook service turns scanned recipe cards into a full book with `claude-haiku-5-5`. Its loop says: if `stop_reason` is `max_tokens`, resume. Once in a while the loop tries to resume with an empty token.

The stop reason alone doesn't promise a token. In Resumable Messages, a beta with the header `resumption-2026-10-08`, every response has `stop_details`, but at `max_tokens`, `server_timeout` or `pause_turn` the `resumption` object inside it can have a type other than `available`, such as `unavailable`. The loop should test the type first. In Python, on the parsed JSON response:

```python
resumption = response["stop_details"].get("resumption") or {}
if resumption.get("type") == "available":
    token = resumption["token"]
else:
    token = None  # decide from response["stop_reason"]
```

Testing for `unavailable` instead would be fragile, because new types can be added. When no token came back at those three stop reasons, the feature's rules for tokenless stops apply.